**Requiring exact claim values in a federated JWT**

An Anthropic federation rule can insist that particular top-level claims in a JWT hold particular values before it applies. This works for claims whose values are strings, and the comparison is exact. A claim with a non-string value falls outside the mechanism and has to be handled by the CEL expression in `match.condition`. The `{claim: value}` pairs for string claims are stored in `match.claims`, which the Anthropic Terraform provider surfaces on `anthropic_federation_rule`.